**The `permissions:` block and workflow logs in anthropics/claude-code**

The `permissions:` block of each GitHub Actions workflow in the anthropics/claude-code repository is to be kept minimal. That instruction comes from the repository's `CLAUDE.md`, which guides Claude Code and other coding agents working there. The same sentence of the file adds a rule about output: tokens and environment variables must never be printed in workflow logs. Both rules close the file's guidance on security hardening for GitHub Actions.